How does a session in Claude Managed Agents learn which network policy and package set its container gets? Those settings live in an environment, a configuration template that is defined separately and can be reused by many sessions. The session only carries a reference to the template. That reference is mandatory: the request that creates a session must include `environment_id`. Environments themselves are created with `POST /v1/environments` and listed with `GET /v1/environments`.